A small software firm already has a video product built on Zoom. A new customer, a public agency, uses Zoom's government version, and the project lead asks whether the credentials the firm holds will be enough.

They will not. The framework-integrations guide in the Zoom plugin for Claude (anthropics/knowledge-work-plugins) says that using the Zoom Video SDK with Zoom For Government, abbreviated ZFG, requires a separate SDK key. That key comes from marketplace.zoomgov.com, at https://marketplace.zoomgov.com/.

The guide states this requirement ahead of its two ZFG setup options, a ZFG-specific package version and a custom web endpoint. The lead should therefore plan to obtain the separate key whichever option the team picks.